A developer at a travel company wants an agent that keeps revising an itinerary document until it passes a checklist. She has not yet chosen between `claude-sonnet-5-6` and `claude-opus-4-8`, and she needs to know which API offers this and whether it restricts her choice.

The feature is called outcomes, and the Managed Agents API provides it. That API is in beta, and every model it supports can work toward an outcome, including both of her candidates. An outcome pairs a description of the finished result with a required rubric that a separate grader scores. She starts one by sending an event to a session, using the `managed-agents-2026-04-01` beta header:

```json
{
  "type": "user.define_outcome",
  "description": "Write a seven-day Lisbon itinerary",
  "rubric": { "type": "file", "file_id": "file_01..." },
  "max_iterations": 5
}
```

Here `file_id` points to the markdown rubric that holds her checklist.